Next to a user's `sub`, keep the newest refresh token and let it replace whichever one you stored before. You save it during Step 5 of the Sign in with Claude beta flow, where the account is created or linked. The value comes from Step 3, the code exchange with `auth.claude.com`: with **Offline access** enabled and `offline_access` in the requested `scope`, that response includes it as `refresh_token`.